An admin on a Claude Team or Enterprise plan handles two related jobs in two different places. Deciding which hosts Cowork's shell commands can reach happens in **Organization settings > Capabilities**. Managing the organization's connectors and desktop extensions happens in **Organization settings > Connectors**. A member who needs a change to a connector or desktop extension should therefore have the admin look at the Connectors page.